**Q: Our laptops keep managed settings alongside the Enterprise Admin Console. I added `forceLoginOrgUUID`, and now one developer's Claude Code won't launch. She has `ANTHROPIC_API_KEY` exported. Related?**

Yes. When a computer's managed settings contain `forceLoginOrgUUID`, Claude Code won't start any session that has `ANTHROPIC_API_KEY`, `ANTHROPIC_AUTH_TOKEN`, or `apiKeyHelper`. If she doesn't need the key, she can remove it, and a gateway configured on the console's **Connection** page doesn't depend on those keys anyway.

If developers on that computer really do need one of the three, identify your organization a different way: put its ID in the `allowedAdminConsoleOrgUUIDs` managed setting and remove `forceLoginOrgUUID`. The computer then follows your console for signed-in developers without blocking API keys. That setting needs Claude Code 2.1.336 or later.